**Q: Need batch and cache rates for Claude models, not just input/output. One place?**

Yes: the Claude Platform Pricing page at https://platform.claude.com/docs/en/about-claude/pricing. It carries the full price list, and that list includes batch discounts and prompt caching rates alongside the base prices per million tokens (MTok).

Look up caching rates for the exact model you call, because the price of a cache read differs from model to model. As one example, Claude Sonnet 5 costs $2 / MTok for input and $10 / MTok for output. Its cache reads are $0.20 / MTok, 5-minute cache writes are $2.50 / MTok, and 1-hour cache writes are $4 / MTok. Batch API requests get a 50% discount on input and output.